**Where is the block's ID? I want to store it in my database.**

*I set a block on a connector for our Claude Enterprise org and expected an `id` at the top level of the response, like most API objects have. Am I missing a field?*

Nothing is missing. A Connector Request Block, the `BetaConnectorRequestBlock` object in the Claude API's beta Connectors API, has no ID of its own. Its job is to stop an organization's members from asking for one directory connector, and it is addressed by that connector's `directory_connector.id`. Store that value, which is the ID of the connector's listing in the connector directory and starts with `mcpd_`. It is also what you pass in the path of the Set Connector Request Block endpoint. The Connectors API is available to Claude Enterprise organizations only.